**What keeps the TypeScript MCP tutorial client from calling tools forever?**

A constant named `MAX_TOOL_TURNS`. Each Messages API response carries a `stop_reason` that says why Claude stopped, and the value `tool_use` means Claude wants tools called. In that case the TypeScript client from the "Build an MCP client" tutorial runs the requested tools and goes around the loop again, for up to `MAX_TOOL_TURNS` rounds. If Claude is still asking for tools when the limit is reached, the client leaves the loop without running them and adds a notice to its output:

```typescript
if (turn === MAX_TOOL_TURNS) {
  finalText.push(`[Stopped after ${MAX_TOOL_TURNS} tool-use turns]`);
  break;
}
```

`turn` is the loop counter, and `finalText` holds the lines that the user will see.